**Replacing a token before Claude reads it**

Carlos, a site reliability engineer, sees that a script Claude wrote printed `notes.txt`, deploy token included. He wants Claude to receive a placeholder.

With Claude Code's experimental Code Mode, where Claude writes JavaScript that the `REPL` tool runs, he uses a `PostToolUse` hook matching `REPL`. The hook prints a changed copy of `tool_response` as `updatedToolOutput`:

```json
{
  "hookSpecificOutput": {
    "hookEventName": "PostToolUse",
    "updatedToolOutput": {
      "code": "(await $`cat notes.txt`.text())",
      "result": "deploy token: REDACTED",
      "stdout": "",
      "stderr": "",
      "toolsUsed": ["Bash"]
    }
  }
}
```

Four fields carry text to redact: `result`, `stdout`, `stderr`, and `error`. Carlos handles a `result` that is missing or `null`, and expects `error` only when the code failed or was stopped. He keeps `code`, `stdout`, and `stderr` as strings, since a broken shape can give Claude the unredacted output. The hook can't be relied on for a refused call's input, which `refusedCalls` can repeat.